A backend developer named Tomás is chasing a slow endpoint. He keeps copying numbers from monitoring charts in his browser and pasting them into his coding session. He would prefer that his assistant reach the running monitoring system itself.

The Grafana (self-hosted) plugin from the Claude marketplace addresses this. It connects Claude Code to a live Grafana instance by way of the official Grafana MCP server. Once connected, Claude Code gains 40+ tools for AI-assisted observability workflows, including tools for querying Prometheus metrics and Loki logs. Because the link is to a live instance, Tomás can request data in plain language from within Claude Code. Setup needs Docker, his Grafana URL and a Grafana service account token.